An audit of workspace configuration needs to know which rate limits someone stored on a Claude workspace and which simply flow down from the organization. In the limit below, 1,000 requests per minute is a stored override against an organization value of 4,000:

```json
{
  "type": "requests_per_minute",
  "value": 1000,
  "org_limit": 4000,
  "source": { "type": "workspace" }
}
```

An inherited limit would instead have `value` equal to `org_limit` and carry `{"type": "organization"}`. The field that draws this distinction in the workspace responses of the Rate Limits API (Admin API) is `source`; pass `include_inherited=true` on the list request to see both kinds.